**Q: As a math coach, I've read that the wrong choices from `k12-check-for-understanding` are meant to sort students into different follow-ups. Is that accurate, and what rules sit behind it?**

That is accurate. Anthropic's skill has each distractor, or wrong choice, correspond to one specific error, preferably a documented one. At least one must reflect a prerequisite gap and at least one an on-grade confusion, so responses route to different next steps. The key (the correct choice) must not be distinguishable by format, length or specificity. A distractor also has to be a place where a real student's reasoning lands: working the error on that stem's numbers must arrive at that choice. This last condition is checked at `references/verification.md`, on the written files.